Marcus has been asked to wire his company's web app up to LaunchDarkly for the first time. He wants the library added and started in the right place, he doesn't want credentials written anywhere without being asked, and he wants to know the project still builds.

The apply skill in the LaunchDarkly plugin for Claude applies LaunchDarkly SDK onboarding in four parts. It installs the dependency, or a dual-SDK pair. It configures env and secrets with consent. It adds init at the entrypoint or entrypoints. Finally, it verifies that the code compiles. The consent condition answers Marcus's concern about credentials, and the compile check answers his concern about the build. The skill is one stage in a longer sequence: the plugin's listing says that apply is nested under sdk-install, and that the next step is run.